With `traces.content_mode` set to `metadata_only`, which is the default when a Claude API telemetry destination (beta) is created, the destination still stores whatever `traces.max_content_bytes` value it has. That number, the per-span cap on prompts, responses and tool inputs and outputs, simply isn't applied in this mode. It starts limiting exported OpenTelemetry spans when `content_mode` becomes `content`.